A game studio uses the Claude API to generate character dialogue. Its engineer tried several speed-ups switched on together, across a few setups, and cut some candidates early. The designers now ask why a favorite idea vanished and whether every pairing was run.

The report from a measured latency search, which weighs many changes on an eval, has a section for this that the standard latency-optimization report lacks: "combinations by configurations". A configuration is one combination of model, effort and thinking. A combination is a set of other changes switched on together, tried on the best configurations. A pass runs a set of configurations over the same tasks, interleaved with the current setup.

The section states what the first pass dropped, on what number, and what was left out. The engineer lists each early cut beside the figure that decided it, then names what was left out.